**One package for an MCP App's server and UI helpers**

An MCP App written in TypeScript has a server that must register tools and resources, and a UI that must talk to the host that renders it. For the first need, the server imports `registerAppTool`, `registerAppResource` and `RESOURCE_MIME_TYPE` from `@modelcontextprotocol/ext-apps/server`. For the second, the UI code creates an instance of the `App` class. Both sets of Model Context Protocol helpers ship in a single package, `@modelcontextprotocol/ext-apps`.

```typescript
import { App } from "@modelcontextprotocol/ext-apps";

const app = new App({ name: "Get Time App", version: "1.0.0" });
```